**Q: Claude Desktop, Microsoft 365 sign-in with the Windows account. Which config key?**

Use `microsoftAuthDefaultAccount`. This managed configuration key arrived in Claude Desktop v2.26454.0 on 2026-10-06 and governs Microsoft 365 sign-in with the Windows account. It is an enum, not a boolean, so the accepted values are `enabled` and `disabled`.

For MDM deployment by plist or registry, the key name is `microsoftAuthDefaultAccount`. For a local configuration file or bootstrap remote configuration, place it inside the `authentication` object in JSON:

```json
{
  "authentication": {
    "microsoftAuthDefaultAccount": "enabled"
  }
}
```

Put `"disabled"` there to turn the option off.